**Decision guide: changing how a provisioned Cardputer boots**

After the m5-onboard skill (cwc-makers plugin) installs the Claude Buddy bundle, the device boots through the bundle's `main.py` in `/flash/`. A short boot log scrolls, a WiFi result appears on the LCD, and a launcher menu opens by itself, showing each `.py` in `/flash/apps/` plus the top-level `/flash/*.py` entries. Arrow or cursor keys move through it, Enter starts an app, and ESC comes back. This flow is set up by `install_apps.py`, which uploads files over the paste-mode REPL and writes `boot_option`, an NVS key, whenever a bundle ships a root `main.py`.

**If you are using the bundle outside the event:** keep the launcher and change the WiFi step. On every boot `main.py` tries the hard-coded network `cardputer`, with credentials in `buddy/device/wifi_event.py`. Either edit that file or remove the `_connect_wifi_with_splash()` call from `main.py`. A failed connect never stops the launcher from appearing, since the attempt is best-effort.

**If you want UIFlow's stock launcher back:** delete the bundle's `main.py` from the device REPL and reset.

```python
os.remove('/flash/main.py')
machine.reset()
```

The stock launcher takes over on the next boot.

**If you are looking for a `boot_uiflow.py` backup:** there is none for this bundle. `install_apps.py` does save `boot.py` under that name before overwriting it, but the buddy bundle contains no replacement `boot.py`, so the stock UIFlow file is never touched.

**If you want a completely fresh start, firmware included:** re-run the skill without `--apps`.